**Turning readiness gaps into a plan with Claude**

Someone who wants a plan for closing their team's gaps before adding AI agents can get a prompt built for that purpose and bring it to Claude. The prompt is assembled from the person's own ratings of five statements about the team. This tool is the readiness exercise "Try it: how ready is your team?", found on Claude Academy in the organizational checklist lesson of "Building Effective Human-Agent Teams."